To drive Claude Managed Agents from Claude Code, a user adds an MCP server named `managed-agents` that Bun launches from `src/server.ts`, the stdio entry point, loading values from `.env`:

```bash
claude mcp add managed-agents -- bun --env-file="$PWD/.env" run "$PWD/src/server.ts"
```

Both paths are built from `$PWD`, the current directory. This is the Claude Code registration step for the TypeScript MCP server quickstart, `mcp-server-typescript`, in Anthropic's claude-quickstarts repository.